**Q: If I understand it right, the Monday brief in Claude for Small Business can run automatically every week and even feed a dashboard. Correct? And what if my numbers just live in a spreadsheet?**

Correct on both counts. Set the /monday-brief workflow to "weekly" during setup and it runs at the same time every Monday. You also have the option to push the brief to a standing dashboard via an artifact or website. A spreadsheet works too: upload it, and Claude builds the brief and your reports from whatever you share. The brief itself puts cash, sales, pipeline and overdue invoices on one page.